**Is a Cloud KMS key mandatory for Enterprise Frontier Safeguards on Google Cloud, and how do I register one along with my buckets?**

Cloud KMS keys are optional. You register them, together with your project's Cloud Storage buckets, through the data controls API. That API is in beta, as is Enterprise Frontier Safeguards (EFS) itself.

The detail that catches people is where the call goes. Although your Claude requests run on Google Cloud's Agent Platform, the data controls API is called on the Claude API rather than on Agent Platform. Using it takes a Claude Console organization that isn't managed through a cloud provider, proof that you own the projects involved, and Anthropic's approval to set keys and buckets.